Opus 4.6 was described by Sarah Sachs, AI Lead Engineer at Notion, in Anthropic's Notion case study. She said: "We've found that Opus 4.6 excels at interpreting what users actually want, producing shareable content on the first try." She added: "Combined with its speed, token efficiency, and surprisingly low cost, it's the first time we're making Opus available in Notion Agent."